A workflow that saves one person 30 minutes a day is probably needed by that person's whole team. That reasoning led one HubSpot product team to share its skills, the workflows it builds for repeatable tasks in Claude Cowork, so any member can use them. The view belongs to Staff Product Manager Sejal Parikh, who said in a Claude customer Q&A that treating skills as team assets rather than personal ones was the biggest change Cowork brought for her.